An internal chat portal lets staff pick a Claude model from a menu, and its developer maintains a hand-written table of which models allow reasoning to be switched off. The Models API can supply this in code. For a given model, `capabilities.thinking.types` tells which values of the Messages API `thinking.type` it supports. Each key should be read by itself, without inferring one type's support from another's.

A supported value does not guarantee that a request succeeds, because it can still be rejected for another reason, such as the effort level (the setting for how much work goes into the response). Claude Opus 5, for example, accepts `"disabled"` at `low`, `medium` and `high` effort but returns a 400 error at `xhigh` or `max`. The portal can build its menu options from `capabilities.thinking.types` and should still handle a 400 error when a request is sent.